**Parsing question: between two tool calls from Claude Opus 5.6, might I get reasoning, a user-facing note, or both?**

A single response can carry either one or both together. They're separate features. Interleaved thinking is the reasoning that Claude does between tool calls. A progress update is a short note addressed to the person watching the agent, and it isn't reasoning, even though it's delivered in a thinking block of its own.

On the Messages API, the beta setting `thinking.display: "updates"` (sent with `thinking-display-updates-2026-08-18`) makes them easy to separate. It fills in the update blocks and leaves the reasoning blocks empty, so a Python loop can test for text:

```python
for block in response.content:
    if block.type == "thinking" and block.thinking:
        print(f"Update: {block.thinking}")
```